`usage.output_tokens_details.thinking_tokens` is a field in a Claude API response that reports the share of output tokens spent on thinking, the reasoning Claude does before it answers. The field matters because the output token count includes the full thinking, while the response displays only a summary of that thinking or nothing at all. Reading it explains why the reported output is larger than the text you can see.